Names under `inference.headers`, the custom headers setting of self-hosted Claude Managed Agents, are read differently by release 0.20.0 than by 0.18.0. The 0.20.0 server interprets each `_` in a name as `-`, and it doesn't start if a name is reserved. As an example, `x_api_key` is read as `x-api-key`, which is a reserved name, so that entry must be deleted. A repeated name blocks startup as well.